`output_config.effort` can be sent per message on Claude Haiku 5.5, on supported platforms, to give each turn its own effort level (how many tokens the model spends) while the prompt cache is preserved. This depends on adaptive thinking. If the request carries `thinking: {"type": "disabled"}`, a per-message value that differs from the current level makes the Claude API return a 400 error.